**Naming a helper by string, by version, or as yourself**

Helpers in Claude Managed Agents (beta) can be named in several ways. A bare ID string is the shortest and stands for `{"type": "agent", "id": ...}`, which can also be written out. Adding `version` to that object fixes one specific version. To have copies of the agent itself do the work, write `{"type": "self"}`.

```json
[
  "agent_01J8XkN5uT3vHpLqRfWdY2",
  { "type": "agent", "id": "agent_01Lm4cV8yQ2tNs7XbKdR5h", "version": 2 },
  { "type": "self" }
]
```

Such a list is the value of `predefined_agents` under `subagents` or `workflows`, in the `multiagent_20261001` type (not on Amazon Bedrock).